Halfway through a school refurbishment, the crew meets a task that nobody priced at the start. Paolo, who handles the contractor's accounts, has to justify a figure and get it agreed in writing.

The Plintify plugin for Claude treats this case in its `nuovi-prezzi` skill, which concerns new prices set in corso d'opera, meaning while the works are in progress. It covers two things. One is the analysis of each new price, built from the elementary prices (prezzi elementari), each with its source. The analysis includes overheads (spese generali), profit (utile) and the discount (ribasso), if there is one. The other is the verbale di concordamento, the agreement report, which the skill covers as a draft. Paolo's figure and the paper that records it both fall within this skill.